`cma-server.project` is a Docker volume label, set to `cma-server`, on the volumes that store session files in the development Compose stack of self-hosted Claude Managed Agents. Filtering on it selects those volumes for permanent removal, a step that follows deleting the database:

```bash
docker compose down --remove-orphans -v
docker volume rm $(docker volume ls -q --filter label=cma-server.project=cma-server)
```

Under a custom Compose project name, export the name as `COMPOSE_PROJECT_NAME` and write it after `project=` in place of `cma-server`. Skipping those changes can erase another stack's data.